**No instructions for Kustomize? Use the Helm ones**

A step in the MCP tunnel compromise response for Claude Enterprise may say nothing about Argo CD, Kustomize or plain `kubectl apply`. In that case, the Helm version is the one to follow. Those Helm commands are written for `values.yaml` and an install called `mcp-tunnel`, so an install named differently puts its own name wherever `mcp-tunnel` appears. For Docker Compose, the working location is the deployment directory of the install. An individual step can override any of these defaults.